**We tried having Claude sign people in to one of our connectors automatically and want to back out. How do I switch it off, and what happens to users?**

The feature you enabled is Claude-issued auth, a beta identity source within Enterprise-managed auth on Team and Enterprise plans. To turn it off, go to the connector in Organization settings > Connectors, open its Managed authorization settings, and choose "Disable." After that, users connect to the service themselves. Claude-issued auth is configured connector by connector, so repeat this for any other connector where you want it off.